Invented UI, static screens and lorem ipsum filler are three problems that prompt wording prevents when Claude Cowork builds a clickable HTML prototype. Telling Claude to use only the team's own components keeps every element tied to the real library. Spelling out each interaction gives test participants a flow to move through instead of images to look at. Requesting realistic content makes screens resemble the product. Design tokens and CSS carry over without alteration when those files are handed to Cowork directly.